**`"result": "deny"` sent with cURL**

`"result": "deny"` inside a `user.tool_confirmation` event rejects a paused tool call in Claude Managed Agents. A paused call is one whose tool-use event has `"evaluated_permission": "ask"`, and that event's `id` goes in `tool_use_id`. The `HEADERS` array holds the common headers, among them the beta header for Managed Agents:

```bash
HEADERS=(
  -H "Content-Type: application/json"
  -H "x-api-key: $ANTHROPIC_API_KEY"
  -H "anthropic-version: 2026-10-21"
  -H "anthropic-beta: managed-agents-2026-04-01"
)

curl -X POST https://api.anthropic.com/v1/sessions/$SESSION_ID/events "${HEADERS[@]}" \
  -d '{"events": [{"type": "user.tool_confirmation", "tool_use_id": "sevt_abc123", "result": "deny"}]}'
```